Facing a deadline, a sector specialist decides to be unmistakable and writes, "I want to complete all 5 tasks for Tesla." He hopes that stating it outright will get the entire report done in one go.

The initiating-coverage skill, which Anthropic publishes in the anthropics/financial-services repository for first-time equity research reports, anticipates this request. When a user explicitly asks for all tasks or the entire workflow, it instructs Claude to do three things: not chain the tasks together, explain the one-task-at-a-time limitation, and offer a starting point. The scripted reply says single-task execution allows for better quality control and review at each stage, and it ends:

```
Would you like to start with Task 1 (Company Research)?
```

An explicit request for everything therefore does not override the rule. The specialist can accept Task 1, then ask for each later task separately.